Two engineers at a moving company share the upkeep of a quote-drafting assistant on Claude Platform on AWS. One can inspect details about recent requests in the browser and adjust the monthly spending cap. The other, holding identical AWS policies, cannot, and they have spent an afternoon comparing policy documents.

Their Claude Console roles explain the gap. Some Claude Console pages bypass IAM action checks, and on those pages both roles, Admin and Developer, see the whole organization's usage, cost, and rate limits. The Admin role goes further: it can also see request metadata on the **Logs** page. An Admin session can additionally change settings outside IAM, such as spend limits for the organization and for each workspace.

The second engineer needs the Admin role for this work. That role's reach is the whole organization, since a Claude Console session is not confined to one workspace.